**What should I tell users whose sessions fail after our rollback?**

*We put self-hosted Claude Managed Agents back on a 0.16.x release, and people want to know whether to wait or start over.*

Tell them to start a new session now. Releases 0.16.x and earlier can't always continue a session that the newer release served.

Whether the earlier session is worth keeping an eye on depends on how it fails:

* If every turn fails with `model_request_failed_error`, the session can continue after your next upgrade.
* If it fails with `unknown_error`, the session has ended and can't continue.

So only users in the first group have a reason to come back to their old sessions.